**Design note: customer-managed keys with Enterprise Frontier Safeguards**

*Scope.* This note covers customer-managed encryption keys (CMEK) for workspaces on Enterprise Frontier Safeguards (EFS). EFS is in beta and gives eligible organizations Zero Data Retention, with safety data written to a bucket that the organization owns.

*Where keys and buckets live.* The platform on which Claude is used narrows both choices. On Claude Platform on AWS, the bucket is in Amazon S3 and customer-managed keys are available with AWS KMS. On Claude Models on Google Cloud (Anthropic managed), the bucket is in Google Cloud Storage and the keys are in Google Cloud KMS. Claude Platform itself, meaning the Claude API set up in the Claude Console, accepts a bucket in either Amazon S3 or Google Cloud Storage.

*Attachment cannot be undone.* Attaching a key to a workspace is permanent, and it switches off some features. The design review should therefore check what is turned off, and compare that with the features the workload uses, before anyone attaches the key.

*The key becomes an availability dependency.* On Claude Platform, if a key that has already taken effect is revoked or disabled, the workspace's requests can go on succeeding for as long as an hour and then fail. A successful test request sent minutes after disabling a key does not show that the change was harmless. Runbooks should treat a disabled or revoked key as an approaching outage for that workspace.

*Per-workspace visibility on AWS.* Access Transparency, the record of Anthropic personnel accessing customer data, is turned on workspace by workspace on Claude Platform on AWS. The rollout checklist should list it separately for each workspace.